`VNC_HOST`, `VNC_PORT` and `MODEL` are the three environment variables that configure Anthropic's Computer Toolset Quickstart, the minimal VNC example of Claude's computer toolset. `VNC_HOST` names the VNC server's host and defaults to `127.0.0.1`. `VNC_PORT` gives the VNC server's port and defaults to `5900`. `MODEL` selects the model to run, with `claude-sonnet-5-5` as the default.